**"Entire organization" and "Specific users/groups" for Claude for Microsoft 365**

"Entire organization" and "Specific users/groups" are the assignment choices when deploying the Claude for Microsoft 365 add-in's manifest in the Microsoft 365 Admin Center. The first fits when all users share the same configuration. The second fits when the admin wrote per-user attributes, and it should match exactly the users who were configured; anyone else would open the add-in with no configuration. On Bedrock direct, the path where the add-in calls Amazon Bedrock without intermediaries, this choice does not limit who can use the AWS role.